**Reference: where Claude Code looks for managed policy**

Every delivery mechanism for Claude Code managed settings carries the same policy keys. Only the storage location and the format differ.

| Mechanism | Location | Shape |
| :- | :- | :- |
| Server-managed | Anthropic's servers, or your gateway | Fetched by Claude Code, with a local cache it can apply at startup |
| macOS configuration profile | `com.anthropic.claudecode` managed preferences domain | Top-level keys of `managed-settings.json`; dictionaries for nested settings, plist arrays for lists |
| Windows HKLM registry | Value `Settings` under `HKLM\SOFTWARE\Policies\ClaudeCode` | JSON in a `REG_SZ` or `REG_EXPAND_SZ` value |
| Windows HKCU registry | Value `Settings` under `HKCU\SOFTWARE\Policies\ClaudeCode` | Same as HKLM |
| File-based | The system directory | `managed-settings.json`, optional `managed-settings.d/`, and `managed-mcp.json` |

The system directory for file-based policy depends on the operating system:

- macOS: `/Library/Application Support/ClaudeCode/`
- Linux and WSL: `/etc/claude-code/`
- Windows: `C:\Program Files\ClaudeCode\`

A file left at the legacy Windows path, `C:\ProgramData\ClaudeCode\managed-settings.json`, has no effect, because Claude Code doesn't read it.

Because the keys match, a policy moves between mechanisms by changing its format. A JSON document that works as `managed-settings.json` becomes the string content of the `Settings` value in the Windows registry. In a macOS profile, the same document is rewritten as property list structures, so an object such as `permissions` turns into a dictionary and a list such as `deny` turns into an array.